**`external_storage.activate`: one argument, no request body**

`client.beta.organization.external_storage.activate` in the Anthropic Python SDK asks Anthropic to check a customer-owned Google Cloud Storage setup for Enterprise Frontier Safeguards, a beta feature. Because the Admin API request has no body, you supply just the ID of the External Storage, Anthropic's record of your bucket.

```python
import anthropic

client = anthropic.Anthropic()

storage = client.beta.organization.external_storage.activate(
    "estrg_01SDCCSbTxrXDpWc1phhtcfK"
)

print(f"status: {storage.status.type}")
```

Passing every check turns the status to `available`. Clicking **Test setup** in the Claude Console issues an identical request.